**Capping `repeat`, `scroll_amount` and `duration` yourself**

`repeat`, `scroll_amount` and `duration` have no upper bound imposed by the SDK in the beta computer toolset for Claude (Python and TypeScript). Your driver, the class that operates the desktop, decides what is acceptable. It should reject a very large `repeat` or `scroll_amount`, a `wait` lasting several minutes, or a point beyond the screenshot's edges. Reject with `ToolError`, and don't adjust the value until it fits. The ceiling of 50 below is an example chosen by the driver's author.

```typescript
import { ToolError } from "@anthropic-ai/sdk/helpers/beta/toolsets";

function checkRepeat(repeat: number): void {
  if (repeat > 50) {
    throw new ToolError(`repeat ${repeat} is too large; the limit is 50`);
  }
}
```